For an offline rehearsal, a library's book-recommendation assistant should run once without its connection to the catalog server. The developer emptied the server list for that run and received a 400 error.

The assistant runs on Claude Managed Agents (beta), where the agent's `mcp_servers` field holds its MCP servers and `mcp_toolset` entries in `tools` reference them. Clearing `mcp_servers` in an `agent_with_overrides` object is refused while the session's effective `tools` still includes an `mcp_toolset` that points at one of the agent's servers. Both fields have to change in the same request. In Python, with `tools_without_mcp` holding every tool to keep and none of those `mcp_toolset` entries:

```python
session = client.beta.sessions.create(
    agent={
        "type": "agent_with_overrides",
        "id": agent.id,
        "tools": tools_without_mcp,
        "mcp_servers": [],
    },
    environment_id=environment.id,
)
```

Later sessions that reference the agent normally still get the catalog server.